An IT administrator at a logistics firm wants to see which of the company's Slack channels have been set up for Claude, and is puzzled that the answer is much shorter than the channel list in Slack. The call for this job is List Slack Channels, part of the Claude Tag endpoints in Anthropic's beta API:

```
GET /v1/organizations/claude_tag/slack_channels
```

It covers one Slack workspace and returns only the channels set up for Claude Tag, newest first by `created_at`. Channels that are not set up are left out on purpose, since Slack is what holds a workspace's full channel list. If the organization owns the workspace only through a Slack Enterprise Grid, the request returns 404 until that workspace is set up.